`account_ids[]`, `api_key_ids[]`, `service_account_ids[]`, `workspace_ids[]`, `models[]`, `context_window[]`, `inference_geos[]`, `service_tiers[]` and `speeds[]` are the filter parameters of the Claude API's legacy Messages usage report, `GET /v1/organizations/usage_report/messages`. Each is an optional array query parameter that restricts the usage returned to the values it lists. For example, `account_ids[]` takes user account IDs, and `models[]` restricts the report to the specified models.

```bash
curl -G https://api.anthropic.com/v1/organizations/usage_report/messages \
    -H 'anthropic-version: 2026-10-21' \
    -H "Authorization: Bearer $ANTHROPIC_API_KEY" \
    -d 'starting_at=2025-08-01T00:00:00Z' \
    -d 'models[]=claude-opus-5-5'
```